# Troubleshooting Common Assumptions About Managed Agents Multiagent Sessions

These entries cover multiagent sessions in Claude Managed Agents (beta), where a coordinator agent delegates to subagents, called through the Python SDK.

**"I can't find the beta header for multiagent."**
No separate header exists to add. Calls under `client.beta.agents.*` and `client.beta.sessions.*` automatically carry `managed-agents-2026-04-01`, which the SDK sets, and that is sufficient for multiagent sessions.

**"I'm writing a dispatcher that opens a session per subagent."**
That code is unnecessary. The coordinator is handed delegation tools automatically and decides for itself when to delegate. The client creates a single session and reads a single stream, as it would without subagents.

**"I'm copying files between agents."**
All agents in the session share one container and one filesystem, because delegation takes place within the session. A file in that filesystem does not need to be transferred from agent to agent.

**"A subagent isn't following the coordinator's system prompt or using its MCP servers."**
Each agent runs in its own thread, a context-isolated event stream with a separate conversation history. The thread's model, system prompt, tools, MCP servers and skills come from that agent's own config, so a separately created subagent needs them set there.

**"A follow-up means briefing a new subagent from scratch."**
Threads are persistent. The coordinator can return to a subagent it called earlier in the session, and that subagent keeps its prior turns, so the follow-up can build on the earlier exchange.